# Decision guide: turning off Claude Code mods

Mods are plugins whose event handlers run inside Claude Code, and they are on by default. The right way to stop them depends on how many you want stopped and for how long. Undoing the same change turns them back on.

| Goal | Action | Side effects |
| :- | :- | :- |
| Stop one mod | Disable or uninstall its plugin in the **Installed** tab of `/plugin` | Acts on that mod's plugin |
| Stop all mods you installed, for a single session | Start Claude Code with `--safe-mode` | Your other customizations are disabled too |
| Stop all mods you installed | Set `disableAllHooks` in `~/.claude/settings.json` | Your settings hooks and custom status line stop too |

The last option looks like this:

```json
{
  "disableAllHooks": true
}
```

Settings hooks are the shell command, HTTP request, or prompt hooks that you configure in a settings file. Two limits apply to `disableAllHooks`. Anything your organization manages continues to run, and a settings file inside the project can override the `true` in your user settings.

The setting also leaves plugins in place. If `disableAllHooks` stops a mod, or an organization's `allowManagedModsOnly` option does, the plugin remains installed, and its skills, commands, agents, and MCP servers still load.

One older approach isn't an option. `CLAUDE_CODE_ENABLE_FUNCTION_HOOKS`, an environment variable from early access, is ignored by Claude Code v2.1.287 and later. A value of `0` doesn't keep mods off, so remove the variable if you set it.